A pull request for a warehouse inventory auditor contains three `# type: ignore` comments and one cast. The author explains that the team's pinned Python SDK rejects the new block that lets the agent fan work out to many helpers, and that this was the quickest way to a passing check.

The reviewer should turn it down. That block is `multiagent_20261001`, which enables dynamic workflows in Claude Managed Agents (beta). Casting it or the `workflow_run.*` events, or silencing the type checker so that an older SDK accepts them, is the thing to avoid in Python and TypeScript alike. The first choice is upgrading to a release that has the types; Python needs 1.13.0 or later. If the team won't upgrade, or no release has the types yet, build the request with cURL or the `ant` CLI and leave a note to upgrade. The value sent as `multiagent` is:

```json
{"type": "multiagent_20261001", "workflows": {"type": "enabled"}}
```